The brand-voice-enforcement skill, included in Tribe AI's Brand Voice plugin for Claude Cowork, lays out a five-step enforcement workflow for Claude. Step one is to analyze the content request. Step two applies voice constants, meaning the brand personality that stays the same across all content. Step three flexes tone for context, adjusting it to the content type and audience. Step four generates the content, and step five validates it and explains the brand choices.